How long should an assistant sit idle? An animation studio asks this about frame renders that take up to 40 minutes and occasionally never return. Its loop uses async tools on the Claude Messages API, where three time limits are the application's to choose.

The first bounds the render itself so that every call ends; the cleanup code must still be able to stop that work, child processes included. The second caps a single wait. The third caps waiting after Claude ends its turn with a call running. Anthropic's Python tutorial picks these values for the last two:

```python
MAX_WAIT_SECONDS = 600
MAX_IDLE_SECONDS = 1800
```

The idle limit should exceed the slowest tool's duration. At 1800 seconds, the loop could end before a 40-minute render finishes, so the studio raises it.